**Last `user` message after a discarded response (Claude API async tools)**

The last `user` message remains the end of `messages` when an application leaves Claude's response out, for example because the response was empty or `max_tokens` cut it off in the middle of a tool call. Any new result for an async tool call goes into that same message. If the message has no block for the call, the result is added, whether it is running or final. Other blocks in the message are left alone. That includes the answer to a wait call, which says how that wait ended.